A marine biologist keeps her field notes in order with a set of Python scripts. Whenever she wants a summary, she copies the text out of a script's output, pastes it into a chat window, and copies Claude's answer back by hand. With hundreds of notes per season, she wants the scripts to ask Claude themselves.

The Anthropic SDK for Python fits this need, because it provides access to the Claude API from Python applications. An SDK is a library that a program imports, and the Claude API is the interface through which programs send requests to Claude. After running `pip install anthropic` on Python 3.10 or later, her script can make the request directly:

```python
from anthropic import Anthropic

client = Anthropic()  # uses ANTHROPIC_API_KEY

message = client.messages.create(
    max_tokens=1024,
    messages=[{"role": "user", "content": "Summarize: three seals seen at dawn."}],
    model="claude-opus-5-6",
)
print(message.content)
```